Researchers at a seed-breeding company keep many of their Claude Enterprise projects private. A developer asked to label every project by crop programme expects to miss those and plans to email each owner instead.

The emails aren't needed. The Admin API for project tags, which is in beta, has two Enterprise Admin API key scopes, and both act on projects across the organization, private projects included. `read:project_tags` reads the organization's tags, each tag's list of values, and the tags set on each project. `write:project_tags` adds values to a tag's list and sets or removes the tags on each project.

To add "barley" as a value and apply it only where a tag is missing, the key needs both scopes, selected by the primary owner. The Claude Help Center article "Track spend by cost code with project tags" says which organizations can use project tags.